**Q: I'm new to Google Cloud. The Palo Alto Networks engineering director mentioned "GSU" when talking about Claude. What did he mean, and why did he like it?**

GSU stands for Generative Service Units, a unit of measurement on Google Cloud. In the Claude Platform case study on Palo Alto Networks, Director of Engineering Gunjan Patel said, "Google has nailed the unit measurement with GSU (Generative Service Units)." He described the units as "granular, usage-based, with flexible commitment periods and pricing structures." According to the case study, GSUs combined with Google Cloud's provisioned throughput capabilities allowed Palo Alto Networks to scale its Claude implementation efficiently.